**The six abstract methods of `Transport` (Python Agent SDK)**

`Transport`, the Python Agent SDK base class for custom channels to the Claude process, declares six abstract methods. `connect()` prepares communication, `write(data)` sends raw data (JSON plus a newline), and `read_messages()` is an async iterator of parsed JSON messages. `close()` cleans up resources, `is_ready()` returns `True` if the transport can send and receive, and `end_input()` closes the input stream. The interface is internal and may change between releases.

```python
async def connect(self) -> None: ...
async def write(self, data: str) -> None: ...
def read_messages(self) -> AsyncIterator[dict[str, Any]]: ...
async def close(self) -> None: ...
def is_ready(self) -> bool: ...
async def end_input(self) -> None: ...
```